Beatriz runs infrastructure for an engineering department whose package mirror and staging database are reachable only from inside the company network. Her developers like Claude Code cloud sessions, but their tasks need those internal systems, so they fall back to running everything on laptops.

Claude Code self-hosted environments are meant for cloud sessions that must run inside your network. Cloud sessions are Anthropic-managed by default; with a self-hosted environment, Claude runs on the organization's own infrastructure instead. Setting one up means deploying runners, and the feature is available on Team and Enterprise plans.

After Beatriz deploys the runners, a developer starts a cloud session and picks the organization's environment. Her first check should be the company's plan, since it has to be Team or Enterprise.